Claude Data needs a data connection before it can create anything. The user connects one of two kinds of source. The first is the company's data warehouse, such as Amazon Redshift, BigQuery, ClickHouse, Databricks, or Snowflake. The second is another app connected to Claude; with Salesforce connected, for example, a user can ask for a dashboard of their Salesforce opportunities.